An `if` test in a dance-studio scheduling bot's health check never passes, although the two values look identical in the log. On a closer look, one of them is `"claude-opus-5-6"` with literal quote characters attached, because string results print as JSON.

The `ant` CLI, the command-line tool for the Claude API, removes those characters with `--raw-output`, or `-r` for short. It prints string results without the surrounding quotes, just as `jq -r` does. Paired with `--transform`, which picks a field by GJSON path, it produces a bare value for the shell:

```bash
MODEL_ID=$(ant models retrieve --model-id claude-opus-5-6 --transform id -r)
```

The similarly named `--format raw` is a separate option. It prints the raw JSON bytes of the response body without auto-paginating, so it is no substitute for `-r`.